A command copied from a colleague's machine fails on a fresh one, where the profile it names was never created or never logged in. In the Anthropic CLI (`ant`) 2.17.0 and later, this is expected behavior unless `--api-key-stdin` or `--auth-token-stdin` hands over a credential, in which case the missing or logged-out profile does not cause the failure. The flag responsible for the check is `--profile <name>`.